Vision is Claude Platform's support for image input, which lets a request to the Claude API include images. The feature accepts a defined set of image formats and applies size limits, so not every image file qualifies as it stands. Images also have a token cost, and that cost is tied to the image's resolution. The supported formats, the limits, the relationship between resolution and tokens, and code examples are published at `https://platform.claude.com/docs/en/build-with-claude/vision.md`.